The **Claude Tag Admin** permission, available in custom roles on the Enterprise plan, gives its holder access to the workspace and channel settings for Claude Tag (Claude in Slack) at `claude.ai/admin-settings/claude-tag`. A Claude Tag admin can edit settings there such as custom instructions and the default model. The same permission also lets the admin open on-call setup, which lives at `claude.ai/oncall`.